**Why a short question can be costly late in the day**

Typing a single line into a Claude Code session that has been open since morning consumes usage for everything said so far. Every request, including each one triggered by a batch of tool results, has Claude read the entire conversation. This is the long context effect, softened by prompt caching, which bills the repeated history at the cached token rate. If you step away for longer than the cache lifetime, your full context gets processed again on the following request, an event called a cache miss.